**Q: We use Claude Tag in our public channels, but some of my work involves people matters and legal questions. Where should I take those?**

Ask Claude in the private channel of the group that is allowed to see the work. With Claude Tag, a private channel is the right place for information that only specific people should see, such as people matters, finance, legal work, or a customer escalation with confidential detail. Claude keeps the same boundary that the channel sets for people. Only members can have Claude read or act there, and its replies are visible only to them. What Claude learns is saved to that channel's own notes, never to the workspace notes that Claude saves in public channels.